A hospital group's scheduling bot is being retired, and Tomás, the systems administrator, has its account ID in a ticket. He wants to look at the account first, possibly change it, and finally archive it.

The Claude API's Organization endpoints give him three calls for a single service account, each addressed by its `service_account_id`:

```
GET  /v1/organizations/service_accounts/{service_account_id}
POST /v1/organizations/service_accounts/{service_account_id}
POST /v1/organizations/service_accounts/{service_account_id}/archive
```

The `GET` is Get Service Account, which retrieves it. The `POST` to the same path is Update Service Account. The `POST` to the `/archive` path is Archive Service Account, so archiving uses `POST` and not `DELETE`.

All three calls require an OAuth access token with the `org:admin` scope, and Admin API keys are not accepted. Tomás can get the token from `ant auth login --scope org:admin` or from a workload identity federation rule.